To list what a memory store contains from a Terraform configuration, one value is mandatory: the store's ID, which looks like `memstore_...`. That ID goes in the `memory_store_id` argument, and every other argument can be left out. The data source that does the listing is `anthropic_beta_memories`, part of the Anthropic Terraform provider (`anthropics/anthropic`), which is public beta software.

```hcl
data "anthropic_beta_memories" "store_contents" {
  memory_store_id = "memstore_..."
}
```